**Questions and answers: the proof of concept after discovery**

A proof of concept (PoC) is an artifact, such as a script, crashing input or failing test, that demonstrates a vulnerability. These answers draw on Anthropic's guide "Using LLMs to secure source code" (May 27, 2026).

*When should the verifier agent build one?*
The guide advises it when the production environment can be sufficiently reproduced in a sandbox. The verifier is then prompted to build and execute a reproducible PoC.

*What does the outcome prove?*
A PoC that works shows the finding is exploitable. A failed attempt to produce one does not prove the finding is a false positive.

*How much did it help?*
Anthropic reports that, across the teams it worked with, an adversarial verifier roughly halved the rate of non-exploitable findings from discovery. Making that verifier also build a confirming PoC brought false positives to near zero, and the combination helped lower the triage and patching load significantly.

*How did one team apply this to open-source packages?*
It scanned the package, generated a PoC, and deployed a mock application that used the package and triggered the PoC. In the team's words, "Validation is the biggest holdup and the PoC is the validation."

*Can PoCs help remove duplicates?*
They can if the harness generates PoCs and patches for each finding: check whether the patch for one finding also disarms the PoCs of others. This is an alternative to another root-cause approach in the guide, which begins with a cheap deterministic pass (same file, same category, line numbers within ten lines of each other) and then has a model apply qualitative rules to the remainder. Deduplication is needed because scanners often flag a single bug at multiple call sites or report multiple symptoms of one cause.